Omar needs to save three values between runs of his Claude Code bottom bar script: a branch name and two counts. He also opens folders that aren't repositories at all, and he wonders what to store then.

The caching example for the Claude Code status line keeps everything on one pipe-delimited line, `branch|staged|modified`. When the directory is not a git repository, it writes `||`, which is three empty fields. The Python and Node.js versions also write `||` if a git command fails. In Bash, writing and reading look like this:

```bash
echo "$BRANCH|$STAGED|$MODIFIED" > "$CACHE_FILE"   # in a repository
echo "||" > "$CACHE_FILE"                          # not a repository

IFS='|' read -r BRANCH STAGED MODIFIED < "$CACHE_FILE"
```

Python and Node.js read the file and split on `|`, as in Python's `branch, staged, modified = f.read().strip().split('|')`. An empty branch then tells the script to leave out the git details.